**Q: For a new hire's training, the hiring-screener skill has Claude write a fresh set of procedures for the role, right?**

Not according to its onboarding checklist. In Anthropic's Small Business plugin, the learning group of the hiring-screener skill's checklist draws on whatever the business already has written down. It lists the SOPs (standard operating procedures) relevant to the role and puts them in reading order.

Two other items belong to the learning group. One is safety and compliance training together with its deadline. The other is the new hire's first-week goal, which the skill wants stated concretely.